**A pull request says "relies on interleaved thinking." Meaning?**

*I'm reviewing an agent built on the Claude API and don't want to approve words that I can't define.*

Interleaved thinking is Claude reasoning again each time a tool result comes back. It happens inside one assistant turn, and that turn can stretch across several API requests.

Anthropic's inventory agent on `claude-opus-5-6` with adaptive thinking shows the pattern. Answering whether product MUG-7 sells out before a reorder lands takes three requests: the first asks for the product record, the second for the supplier record, and the third gives the answer. Those three form a single assistant turn, with thinking after each result.

In your review, confirm that the loop sends thinking blocks back unchanged. Editing or rebuilding them gets a 400 error.